**Do I need to redo my caching math after dropping block-level markers?**

*We tuned prompt order and budgets around explicit breakpoints. Now we're moving a Claude service to the single top-level `cache_control` field.*

The rules you tuned for carry over, because automatic caching runs on the same infrastructure as explicit breakpoints. Four things are identical in both modes: pricing, minimum token thresholds, context ordering requirements (the prefix runs `tools`, `system`, then `messages`), and the 20-block lookback window, which caps the search for an earlier cache entry at 20 positions per breakpoint.

What changes is placement: the system puts the breakpoint on the last cacheable block instead of where you marked it. Check your platform too, as Amazon Bedrock (`bedrock-runtime`) does not offer automatic caching.